**A conversation about getting a Google Cloud project into the Verification Portal**

Noor and Desmond work at different companies, and each wants to link a Google Cloud project to Anthropic.

**Noor:** I reach the Claude Console through Google Cloud. Do I just sign in at https://portal.anthropic.com?

**Desmond:** That is the Verification Portal's address, but your route differs. Anyone who signs in to the Console through Google Cloud or AWS goes to the Console's Grants or Programs page, https://platform.claude.com/settings/grants, and clicks **Open Verification Portal**.

**Noor:** And you? Your company had no Anthropic organization.

**Desmond:** That didn't stop us. I created a free account in the portal and picked **Company or organization**.

**Noor:** What happens once I'm inside?

**Desmond:** Open https://portal.anthropic.com/linked-accounts and click **Link account**. Choose Google Cloud, give it the project's ID, then click **Next**.

**Noor:** I copied the project number this morning.

**Desmond:** The form wants the project ID. The number is a different value, so fetch the ID.

**Noor:** Then the portal links it?

**Desmond:** First it shows a setup for the project you entered. A project owner has to run that setup in that project.

**Noor:** Our owner will ask what Anthropic gets.

**Desmond:** Read-only access to the project's basic details and to its IAM policy.

**Noor:** She likes rewriting scripts in her own style.

**Desmond:** Ask her to leave this one alone. Verification checks for precisely the setup that the portal displayed, so it has to be run as shown.